The head of engineering at a tutoring company would like to see how other teams handle three recurring worries: testing a whole agent from start to finish, choosing whether to move to a newer model, and knowing that students still get the quality they expect.

Those three practices are what Anthropic says its on-demand webinar "Evals for AI Agents: How Product Builders Get the Most Out of Every New Model" demonstrates. Anthropic's Applied AI team draws on the teams it works with and shows how they evaluate agents end to end, how they decide quickly whether a new model is worth switching to, and how they stay confident that their product performs at the level customers expect. End-to-end evaluation matters because, in Anthropic's description, an agent takes several steps before a customer sees output and can fail differently at each one. The examples come from startups building on Claude.